**CloudFormation deploy fails on a taken bucket name**

The CloudFormation deploy for customer-owned storage on Amazon S3 can fail because the bucket name you entered is taken. Customer-owned storage is part of Enterprise Frontier Safeguards (EFS), which is in beta. To recover, delete the failed stack and the storage destination, meaning the bucket's entry under **Storage destinations** in the Claude Console. Then connect a new storage destination with another bucket name.